If a client asks a Model Context Protocol (MCP) server for a prompt template by an invalid name, or leaves out an argument that the prompt requires, the server SHOULD answer with the standard JSON-RPC error Invalid params, code `-32602`. Both mistakes share that one code in the 2026-07-28 specification. When the failure is instead an internal error, the recommended response is Internal error, code `-32603`.